Expense reimbursements at a regional theater pass through several people, and the new finance director cannot get two employees to describe the route the same way. Before changing anything, he needs an accurate picture of what happens now. That picture is the first step of the process-optimization skill in Anthropic's Operations plugin, a skill that analyzes existing business processes and recommends improvements. The step is called "Map Current State", and it gives Claude three instructions:

- Document every step, decision point and handoff.
- Identify who does what and how long each step takes.
- Note manual steps, approvals and waiting times.

Applied to the theater, the map would record each stage of a reimbursement, the person responsible, the time it takes, and where a claim sits waiting for approval. The skill's next step, "Identify Waste", follows this mapping.